Family historians using a genealogy assistant build up extremely long conversations, and sometimes they fix a misspelled surname in a message far down the thread. On such turns the developer gets no location for the change, and her error handler hides Claude's reply from the user as if the call had failed.

The call did not fail. Cache diagnostics on the Messages API, which compares a request with the one named in `previous_message_id`, returns the type `unavailable` when diagnostic information cannot be provided. One case is a very long conversation whose only change sits deep in the message list, beyond the comparison horizon, so no precise location might be reported.

The feature is best-effort and never blocks or fails a request. The handler should display the reply as usual and just log `unavailable`. If that type persists, apply the manual prompt caching troubleshooting checks.